Where can a Claude Platform developer look after browsing Anthropic's example remote MCP servers, the third-party servers that Claude reaches through the MCP connector API? GitHub holds a larger collection, with hundreds more MCP servers to be found. Any remote server chosen should be one the developer trusts, with its terms and security practices reviewed ahead of connecting. The repository is named modelcontextprotocol/servers, and its address is https://github.com/modelcontextprotocol/servers.